Batch API and Skills API data falls within the scope of customer-managed encryption keys (CMEK) on Claude Platform. The coverage applies to the data those two APIs store at rest, which is encrypted with the key the customer supplies. Backups and snapshots are covered too, because they inherit that key.